Viktor Bondarenko, a freelance developer, has finished Anthropic's Agent SDK workshop and wants to build a booking assistant for a client. So far he has been pasting fragments of workshop exercises into a new folder, unsure where the library itself is kept.

The Python Claude Agent SDK lives in the GitHub repository anthropics/claude-agent-sdk-python:

```
https://github.com/anthropics/claude-agent-sdk-python
```

Its README and its `examples/` directory are the first starting point that the workshop recommends for building something real. Viktor should open the repository, read the README, and then go through `examples/`.

The workshop lists two further starting points after that one: the cookbook agents in the `claude_agent_sdk` directory of anthropics/claude-cookbooks, which are production-shaped reference implementations, and the breakout agent he worked on during the workshop, with its mock tools swapped for real integrations.